Anthropic's Compliance API, the set of endpoints under `/v1/compliance/*`, allows 600 requests per minute. The figure is a single limit that all of those endpoints share, and it is counted for each parent organization, the top-level container that centralizes identity in a Claude Enterprise tenant. A standalone Claude Console organization has no parent organization, so its 600 requests per minute are counted for the organization itself. The remote session endpoints carry a second request budget on top of the shared limit.